Content on a desktop can be moved up, down, left, or right by a specified amount when Claude is operating the machine. Occasionally an application ignores the attempt and the view stays where it was, in which case a keyboard alternative such as Page Down can help. The directional movement comes from the scroll action of Claude's computer use tool, and scrolling reliability is counted among that tool's limitations.